A general counsel at a small robotics firm is about to engage patent counsel for a full study of whether a gripper design can be sold. He wants to know what that study still has to answer after a first look has been done.

The fto-triage skill in Anthropic's ip-legal plugin (claude-for-legal repository) includes this as a step. After its claim-chart first pass, it has Claude list the open questions that a real freedom-to-operate (FTO) study would resolve. The skill names five: enforceability, prosecution history, IPR outcomes, license availability, and the enforcement history of the assignee.

These are listed as open because the triage is a structured first look at potentially blocking patents, not an FTO opinion. The general counsel can take the list to patent counsel as the work that remains.